The stdio transport, in which a Model Context Protocol (MCP) client runs the server as a subprocess and uses standard input and output, is well suited to development and testing. It does not fit production deployments where client and server need to run on different machines. Those deployments call for another transport option, and the alternatives have trade-offs of their own.